**I run a small online shop on PayPal. What does the Claude connector offer for orders, refunds and looking at transactions?**

For those three areas, the PayPal MCP server in the Claude marketplace lists six tools in total. Orders have three of them: `create_order`, `get_order` and `pay_order`. Refunds have two, `create_refund` and `get_refund`. Transactions have one, `list_transaction`, which is written in the singular. Orders and refunds each pair a `create_` tool with a `get_` tool, and orders add `pay_order` as a tool separate from creating the order. These tools line up with the transaction details and payment processing that the listing says AI assistants can access and manage.